**Oracle and null defined**

An oracle is either the reference answers or an input that must pass. A null is empty output or a constant answer. In an eval for a Claude-powered app, each has a known target score:

| Input | Expected result |
|---|---|
| Oracle | ~100% |
| Null | ~0% |

Each one travels through the whole path, runner plus grader, and the check happens before the first paid full run. Handing them to the grader alone does not satisfy the check.